Lena runs platform engineering and has three wishes for the automatic security checks in her team's Claude Code sessions: flag a forbidden key prefix, teach the reviewer a rule about admin routes, and silence one built-in warning that she finds noisy.

The security-guidance plugin for Claude Code grants the first two through its two extension points. A YAML or JSON patterns file, such as `.claude/security-patterns.yaml`, extends the string match that runs on each file edit, which suits the key prefix. A Markdown guidance file, `.claude/claude-security-guidance.md`, feeds the model-backed reviews at the end of each turn and on Claude's commits, which suits the admin rule.

The third wish is unavailable. Both files are additive: they add checks but cannot disable built-in ones. Lena can only turn off a whole layer, for example the per-edit check with `ENABLE_PATTERN_RULES=0`.